**Queued messages in Claude Code cloud sessions**

A queued message is one sent in a Claude Code cloud session while Claude is working. It waits in the queue until Claude reads it. During that wait, clicking the ✕ on the message takes it back, and its text returns to the message box, where it can be edited or replaced with something else. Once Claude has read the message, it stays in the conversation.